Writing the failure branch for a museum's image-archive agent, a developer catches the exception from an interrupted download and is about to pass its message along, reasoning that more detail makes debugging easier.

The developer is building a driver, the code that operates the browser for the browser toolset (beta, Python and TypeScript SDKs). When a download doesn't complete, the driver reports a `download_failed` state change with an `error` value. Write `error` as a fixed phrase, such as "download failed", rather than the exception's text. An exception's text can contain the file's path or the URL.

This keeps failures consistent with how the SDK treats paths elsewhere. It includes a download's `path` in the state report only when the file policy's `expose_download_paths` (TypeScript: `exposeDownloadPaths`) is true and the file is inside the download directory. A raw exception message could reveal a path even with that option set to false.